The Teable plugin's listing in the Claude marketplace says which models produce the output of Teable's own AI features. AI fields, routines, App Builder and the AI steps inside apps and automations all run on AI models that Teable operates. In the listing's words, "Teable's models, not Claude, write those results." The plugin lets a user work with Teable projects from Claude, but it does not make Claude the author of what these features generate.